**Null values and `"end_turn"` in a Claude Messages API response**

A successful response can include top-level keys whose value is `null`, so a parser for the Claude Messages API should accept nulls. The sample HTTP 200 reply to `POST /v1/messages` has three such keys at its top level, namely `diagnostics`, `stop_details` and `stop_sequence`. Of the keys that begin with `stop_`, only one holds a string in that reply. The string is `"end_turn"`, and the field that holds it is `stop_reason`:

```json
"stop_reason": "end_turn"
```